**Finding memory-safety bugs in C code with an agent**

Security engineers looking for memory-safety bugs in a C target can build an agent for the job on the Claude Agent SDK. Such an agent produces a threat model, searches for bugs with built-in file tools, and delivers triaged findings as a structured report. The Claude Cookbook recipe that builds it, dated April 2026, is "The vulnerability detection agent".